**Q: I have dozens of Claude Code skills and suspect some have broken headers. Is there a way to check them all without opening each file?**

Yes. Point `claude plugin validate` at the skills directory, and it finds the `SKILL.md` files whose frontmatter (the YAML metadata at the top) doesn't parse. You can run it on ordinary skill folders:

```bash
# project skills
claude plugin validate .claude/skills

# personal skills
claude plugin validate ~/.claude/skills
```

This check needs Claude Code v2.1.233 or later. It's worth running because a skill with malformed frontmatter loads with empty metadata: its slash command still works, but Claude can't match requests against its `description`.